A board-game publisher uses the Claude API to turn designers' rough rules into polished rulebooks. The developer has written a script that swaps card names for placeholders before each request and swaps them back afterward, on the guess that anything sent might end up shaping a future model. The script breaks whenever two cards share a word.

That guess doesn't match Anthropic's stated practice on Claude Platform: Anthropic does not train Claude models on enterprise data without explicit permission. If the publisher hasn't given that permission, its rulebook drafts aren't used for training, and the placeholder script isn't needed for that purpose. Training and storage are separate questions, though. Whether Anthropic keeps copies of prompts and responses depends on the workspace's setup. On Anthropic-managed storage, for example, it stores encrypted copies.